**"Switch models when a message is flagged" and subagents**

"Switch models when a message is flagged" is a setting with a value named "Ask each time". Claude Code 2.1.318 (November 4, 2026) changed how subagents behave under that value: they stop instead of switching models. The change was tied to the "Ask each time" value, and it concerned subagents specifically.